The file arm is one of two ways that Anthropic's data-file question set gave a CSV to Claude. It uploads the CSV through the Files API and uses the `code_execution_20260120` tool, whereas the in-context arm puts the rows in the prompt itself. Anthropic compared the two on Claude Sonnet 5 and Claude Opus 5 on August 19, 2026, using 25 aggregate questions over 1,862 rows of liquor-sales data, with three runs per configuration and thinking disabled.